**We cached token counts for all our prompts back on Claude Opus 4.6. Tokens are tokens, so I can reuse them after moving to Claude Opus 5.6, correct?**

No, recount them. Claude 4.7 and later models, along with Claude Mythos Preview, use a newer tokenizer (the component that splits text into tokens). Identical input text comes out to approximately 30 percent more tokens than on earlier models such as Claude Opus 4.6.

Multiplying your old numbers won't be exact either, since the increase depends on the content and the shape of the workload. Run each prompt through the token counting endpoint, `messages/count_tokens`, with `model` set to the one you plan to use, here `claude-opus-5-6`.